The Microsoft 365 connector has three limits on email attachments in Claude. Claude can't attach files to the drafts it creates, it can't forward a message that has attachments, and it can't send a draft that has attachments. These limits hold even when write actions, the connector's abilities to make changes such as sending mail, are available. Forward or send those messages from Outlook instead.